One-hour cache writes in Claude API prompt caching store a prompt prefix with the longer lifetime. Prices per million tokens (MTok) for these models are:

| Models | 1h cache write |
| --- | --- |
| Claude Fable 5.2, Mythos 5.2 | $16 |
| Claude Fable 5.1, Mythos 5.1, Fable 5, Mythos 5 | $20 |
| Claude Opus 5.6, 5.5 | $8 |
| Claude Opus 5, 4.8, 4.7, 4.6, 4.5 | $10 |
| Claude Sonnet 5.6, 5.5, 5 | $4 |
| Claude Sonnet 4.6 | $6 |
| Claude Haiku 4.5 | $2 |

Mythos 5.2, 5.1 and 5 have limited availability.